**Q: I'm new to all this. A check called "step 11" came up in our plugin marketplace CI. What does it actually look for?**

Step 11 is the invariants step of the `validate-plugins` action from anthropics/claude-plugins-community. Invariants here are fixed hardening rules, and step 11 applies rules I1–I9 to the full marketplace. In order, they cover sort order of the entries, duplicates, bounds on descriptions, https-only sources, a required SHA pin, a filename that matches its entry, no direct edit of the assembled marketplace file, vendored paths that really exist, and no shell metacharacters. The filename and direct-edit rules (I6 and I7) apply to repos that store one entry per file. These rules are security and policy checks that are intentionally stricter than the canonical schema.